**Trying out a plugin's MCP tools on a local setup**

To test a Claude Code plugin command that depends on MCP (Model Context Protocol) tools, an author starts with setup: the server is configured in `.mcp.json`, and the plugin is installed locally in `.claude-plugin/`. Running `/mcp` then confirms that the tools are available. After that the author runs the command that uses them, and finally reviews the debug output:

```bash
claude --debug
```

These five steps make up "Local Testing" in the mcp-integration tool-usage guide of Anthropic's plugin-dev toolkit.